# TypeScript or Python for an MCP server that serves skills to Claude

Claude loads skills from MCP servers that implement the MCP Skills extension. The protocol requirements are the same in both languages, but the two MCP SDKs leave different amounts of work to the developer.

**What either server must do.** It serves MCP revision 2026-07-28 over Streamable HTTP, or over stdio when Claude Code is the client, and it continues to answer `initialize` for the earlier revisions that it already serves. Its `server/discover` response includes these members, among others:

```json
{
  "supportedVersions": ["2026-07-28"],
  "capabilities": {
    "resources": {},
    "extensions": { "io.modelcontextprotocol/skills": {} }
  }
}
```

**Choose TypeScript if you want the SDK to serve the skills.** The package `@modelcontextprotocol/server` 2.5.0 declares the extension, computes the digests of the skill files, and replies to `skills/list`, `skills/get` and `resources/read`. One condition applies: serve with `createMcpHandler` or `serveStdio`. A server that calls `server.connect()` with a Streamable HTTP or stdio transport refuses `server/discover`, and Claude then lists none of its skills. Check an existing TypeScript server for that call before you add skills.

**Stay on Python if you can write the methods yourself.** The Python SDK, `mcp` 2.3.0, ships no skills helper. You add the Skills extension methods through the SDK's `Extension` class.